Side-by-side tests of multiple models, judged on accuracy and reliability, decided which model the data integration company Matillion adopted. Claude consistently gave the best results on both counts, with no version specified, according to the executive who called the decision "entirely data-driven." That executive, quoted in Anthropic's Matillion case study, is Julian Wiffen, Matillion's Chief of AI and Data Science.